Check a conversation for thinking blocks before giving its executor model a different advisor model. With the Claude Messages API's beta advisor tool (header `advisor-tool-2026-03-01`), the advisor's ID lives inside the tool definition, so a mid-conversation swap modifies the tool list, and thinking blocks in the history call for care when that happens. The new advisor may also return the other result variant, plaintext or encrypted, so handle both. In API terms, changing the advisor's `model` is an edit to `tools`.